Screenshots, receipts, a watch-service hit and customer confusion reports are the kinds of evidence Claude asks about before drafting a cease-and-desist letter. Alongside them it collects the infringer's identity, the accused mark, copy or product, the location (URL, marketplace listing, physical retail, social media) and two dates: first observation and earliest documentable use. The aim is a factual description rather than a string of adjectives. These questions make up the second step of send mode in the ip-legal `cease-desist` skill from Anthropic's claude-for-legal repository.